# Design Note: Where a Managed Agent's Fetchable URLs Come From

**Context.** Our support agent is created with the Claude API's Create Agent endpoint (`POST /v1/agents`, in beta under `managed-agents-2026-04-01`). It has the built-in `web_fetch` tool and two custom tools that we define in the same `tools` array, `search_kb` and `read_ticket`. We want it to follow links returned by `search_kb` and ignore links returned by `read_ticket`.

**Two available controls.** The `web_fetch` override in the `configs` of `agent_toolset_20260401` can filter by destination or by origin. Destination filtering uses `allowed_domains` (fetch only from listed domains and their subdomains) or `blocked_domains` (never fetch from them), and one override cannot have both. Origin filtering uses the optional `url_sources` object, which says which sources contribute URLs the tool may fetch. Without `url_sources`, every source is allowed.

**Decision.** Our requirement concerns origin, so we set `url_sources.client_tool_results`, the filter for custom tools' results. Its options are `"all"`, which is the default, `"none"`, an `only` list or an `except` list. The two strings abbreviate `{"type": "all"}` and `{"type": "none"}`. We chose `only`, under which just the named tools' results contribute URLs.

```json
{
  "name": "web_fetch",
  "url_sources": {
    "client_tool_results": {
      "type": "only",
      "tools": [
        { "type": "tool_reference", "name": "search_kb" }
      ]
    }
  }
}
```

**Constraints.** Each listed name must match a custom tool in the same `tools` array. The list holds between 1 and 128 entries with no repeated names. If we retire `search_kb`, we must change the value to `"none"`, since an emptied `only` list is rejected.